**After all the folding, what does the support desk in Anthropic's single-agent-loop-kit end up looking like? Is there a finished version I can look at?**

There is. The support-desk example's `single_loop/` directory contains the same support agent built as a single loop, in place of the router and six subagents found in `app/`. Note that it is described as "one end state", not as the only possible outcome. That fits the kit's approach: single-agent-loop-kit does not assume a single loop always wins, and a subagent only goes away when the eval numbers show that its replacement holds.